**Sample status notice: telling plugin authors about an encryption key outage**

A platform team in a Claude Enterprise organization can adapt this notice when its customer-managed encryption key becomes unavailable. It covers the Plugins API, which inventories and manages the organization's plugins, and it applies only to organizations that use such a key.

> **Subject: plugin publishing is paused, access controls are still available**
>
> Our encryption key is currently unreachable, which limits part of the Plugins API.
>
> **Paused.** Four operations return `400` with `cmek_key_disabled` or `cmek_key_network_blocked`:
> 1. Creating a plugin
> 2. Adding a version to an existing plugin
> 3. Switching the served version, meaning the version that members receive
> 4. Downloading a version's archive
>
> **Possibly refused.** Deleting a plugin from the library marketplace (the marketplace created by our first upload) can return `400 cmek_key_disabled`, which leaves the plugin in place.
>
> **Partly available.** Listing plugins and looking one up should normally go through. Expect `display_name`, `description`, `manifest_version`, `release_notes`, and `components` to be `null`, with every other field showing its regular value. Any request named so far may also answer `503`.
>
> **Unaffected.** Installation settings, which decide who can use an organization-owned plugin, behave normally. Administrators can view them, set them for the organization or for one group, and remove them.
>
> **What ends this.** When the key is back, the five fields are populated again. Uploads, downloads, served-version changes, and library-marketplace deletes no longer fail on account of the key.

The "unaffected" paragraph gives administrators something to act on: they can still change who has access to an organization-owned plugin, even though they cannot roll it back to another version.